An office manager at a small nonprofit has three chores: get a short summary of a long grant report, obtain a certified digital signature on an agreement, and produce a brand-new PDF flyer. He has the PDF Viewer plugin from the GitHub repository anthropics/knowledge-work-plugins and asks whether it handles them.

None of the three fits. The plugin's `view-pdf` skill, Claude's instructions for the live viewer, lists them as out of scope:

- **Summarization and text extraction:** the skill says to use the native Read tool instead, so Claude reads the grant report directly.
- **Certified digital signatures:** the skill does image stamping only, which places a picture of a signature on the page.
- **PDF creation:** it works on existing PDFs only.

The viewer exists to show the user a document and collaborate on markup, such as highlights, stamps and form filling.